**Q: I added a Premium seat to our Claude Team plan halfway through the month. When does our included API credit go up?**

The increase shows up in next month's credit. The Claude API credit on a Team plan is calculated from the seats on the plan when each billing month begins, and that rule applies to your very first credit as well.

Suppose you have three Standard seats at $20 USD each and two Premium seats at $100 USD each. That comes to $260 USD a month. With one more Premium seat, the following month's credit becomes $360 USD. Seat credits are pooled into one balance, which can't exceed $500 USD per month.